An HR business partner is updating job descriptions for a product group and finds they no longer match reality. A product manager is shipping code, and a backend developer is writing interface copy. She wonders whether other teams see the same drift.

Fiona Fung, Director of Engineering for Claude Code and Claude Cowork, reported it on her own team at Code w/ Claude SF 2026. Claude and AI had reshaped roles across the Claude Code team, she said. Product managers (PMs) coded a lot. With Claude, nontraditional coders were able to do more engineering, and engineers took on things like content and design, work that was traditionally not on the technical side. Fung contrasted this with the earlier arrangement of fixed roles, in which engineers wrote code, PMs planned and designers designed.